To compare the cost of medium and low effort on a Claude model, a developer might run half a conversation at one level and then flip the top-level setting for the rest. The totals would mislead, because the flip can invalidate the prompt cache and that cost gets attributed to the effort level being tested. A clean comparison gives each level its own session. The rule behind it is that effort stays fixed within any session whose cost is measured, which keeps cache invalidation noise out of the results.